# How to Adapt the Vercel Self-Hosted Sandbox Quickstart

The demo at `managed-agents/self-hosted-sandboxes/vercel` in `anthropics/claude-quickstarts` pairs a webhook function (`api/webhook.ts`) with a runner (`runner/runner.mjs`) that executes a managed-agent session's tools inside a Vercel Sandbox. Four settings matter when you change it.

**Know the time limit.** In `vercel.json`, the function has `maxDuration: 60`. Starting a sandbox is not instant: `Sandbox.create()`, `writeFiles()` and `npm install` together need 15 to 25 seconds before the function sends its response. The runner is detached once it starts.

**Shorten the cold start.** Bundle `runner/runner.mjs` with esbuild and upload the bundle. According to the quickstart, this removes about 10 seconds.

**Check what ships.** The runner's code travels with the function because `vercel.json` uses `includeFiles` for that purpose. The function then uploads the runner to each sandbox it creates.

**Keep the SDK versions aligned.** The version range `@anthropic-ai/sdk ^1.0.0` applies in two places: the function itself and the `npm install` performed in the sandbox. Sharing one range is what makes the sandbox's worker API match the API the function was built against.

**Open the network for your tools.** Outbound traffic from the sandbox is governed by a network policy that allows two destinations, the Anthropic API host and `registry.npmjs.org`. If a tool has to reach any other host, add that host in `Sandbox.create()`.

A production deploy is run from the `vercel` directory:

```sh
vercel deploy --prod
```